`cursor:extension/anthropic.claude-code` is the install link for the Claude Code extension in the Cursor editor:

```
cursor:extension/anthropic.claude-code
```

Opening the link brings up a page for the extension, and clicking **Install** there adds it to Cursor. This is the Claude Code extension for VS Code, which can be installed in Cursor as well. Signing in to Claude Code comes after the installation.